**Two Claude APIs with almost the same name: "Usage and Cost API" and "Usage and Cost Analytics API". What's the difference?**

Both cover an organization's usage and cost data on Claude Platform. The difference is their status.

The **Usage and Cost Analytics API** tracks your organization's usage and costs, and it is in beta. Its endpoints are `/v1/organizations/analytics/usage` for usage and `/v1/organizations/analytics/cost` for cost.

The **Usage and Cost API**, without "Analytics" in its name, is the legacy API for that data. Its usage endpoint is `/v1/organizations/usage_report/messages`.

The path tells you which one a piece of code is calling: `analytics` marks the beta API, and `usage_report/messages` belongs to the legacy one. A Claude Enterprise organization calls the Analytics API with a key that has the `read:analytics` scope.